The `output_config.effort` field affects Claude API prompt caching when its value differs between requests. A change can invalidate the messages cache, and on some models it can invalidate the tool and system caches too. One case isn't a change at all: sending the default effort explicitly is equivalent to leaving the field out of the request.